**When a local marketplace no longer serves the plugin being evaluated**

Suppose a Claude Code marketplace was added from a local folder, and that folder's catalog has become unreadable or has dropped a plugin's entry. A session could not load that plugin from the marketplace now. If you name the installed plugin, for example `formatter@my-marketplace`, as the target of `claude plugin eval`, the command declines to test it. Its exit code is 1, and its message says the plugin "cannot be evaluated where sessions load it". To learn the specific failure, read the sentence that comes right after `no session could load it now.` in that message.